**"Search, preview, decide" in five steps**

Finding a community legal skill across watched registries (the skill collections on a user's watchlist) is organized as five steps. The indexes of the registries are fetched first, then searched, and the matches are presented. The fourth step is a preview of a match's whole `SKILL.md` definition file, and the fifth covers adding a new registry. This sequence, with the stated purpose "Search, preview, decide.", is the workflow of `registry-browser` in Anthropic's Legal Builder Hub plugin, found in the anthropics/claude-for-legal repository.